# A pairing session: "It says not found, but the path is right"

Two engineers are debugging a call to the Admin API for organization webhooks, a beta on the Claude API for receiving events about an organization.

**Noor:** My HTTP client calls `GET /v1/organizations/webhooks/{webhook_endpoint_id}` and gets a `404`. So the ID is wrong?

**Sam:** Possibly. An ID that matches no endpoint in our organization does return `404`, but four other problems return the same status. Try the list request, which has no ID in it.

**Noor:** `GET /v1/organizations/webhooks` gives `404` as well.

**Sam:** Then look past the ID. Are you sending `anthropic-beta: webhooks-2026-10-07`? Every request needs it, and omitting it returns `404` where you might expect `400`.

**Noor:** It's there. Could my permissions be the cause?

**Sam:** Separate two things. If your account's role lacks a permission, you get a `403`, and the error names the permission. If the credential is of a kind these requests don't accept, you get a `404`. The accepted kinds are an Admin API key, an access token with the `org:admin` scope, and a personal or service account key scoped to the organization.

**Noor:** I'm using an Admin API key.

**Sam:** That leaves the organization itself. Requests return `404` when Anthropic hasn't turned on organization webhooks for it, and also when it has HIPAA readiness enabled, because such an organization can't use the feature.

**Noor:** We don't have HIPAA readiness enabled, and we can't use customer-managed encryption keys.

**Sam:** Organizations that can use those keys get organization webhooks, unless HIPAA readiness is on. Any other organization, like ours, requests access from its Anthropic account team.